A code reviewer at a moving company spots that a migration script uses one name and one folder everywhere. The script is meant to bring up a new deployment of Claude's link to the truck-dispatch server and then tear down the old deployment.

That would mix up two installs. When an MCP tunnel in Claude Enterprise changes its certificate option, a second install replaces the running one, and each has its own name and its own directory.

For the second install, the developer chooses another install name and uses it in every step and command for that install, in place of `mcp-tunnel`. The work happens in a new directory, which protects the first install's files from being overwritten. Removing the first install, whether early or after the second passes the setup page's tool call test, goes back to the first install's name and directory.